**Briefing: risk and threat products among businesses that use Claude**

"Powered by Claude" is Anthropic's curated directory of businesses that use Claude. Several of its entries deal with risk, each in a different place. The descriptions below follow the companies' listings.

**Mobile devices.** iVerify (Cybersecurity) works in mobile EDR, short for endpoint detection and response. It protects iOS and Android against fileless malware, smishing (phishing by text message), malicious apps, ransomware and credential theft.

**Nation-state risk.** Strider (Cybersecurity) runs an AI-driven Strategic Intelligence Platform that fuses proprietary and customer data to give insight into nation-state risks and competitive threats.

**Security validation.** Synack (Cybersecurity) is represented by Sara, the Synack Autonomous Red Agent. Sara enhances Synack's Penetration Testing as a Service (PTaaS) platform by joining autonomous AI capabilities with human-in-the-loop analysis.

**Open-source packages.** Socket pairs automation with people as well. Its malicious package detection applies LLM-based code analysis alongside investigation by its internal research team, looking for malicious code and for typosquatted packages, whose names mimic real ones.

**AI models inside software.** Snyk's AI Trust Platform supplies an AI Bill of Materials (AI BoM), which gives visibility into models embedded in software. Its AI model risk registry helps measure and mitigate risks like model jailbreaking.

**Financial crime.** Parcha appears under Business intelligence rather than Cybersecurity. Its AI agents help fintechs and banks with financial crime compliance. According to Parcha's listing, Airwallex, Pipe, Flutterwave and IG use them to carry out business due diligence, cut false positives in AML (anti-money laundering) screening, and verify documentary evidence in real time.